**Q: Why isn't one "file downloaded" event enough? My executor just waits for the file and then reports it.**

A download runs asynchronously and may still be going after the click that launched it has returned. For that reason the browser use tool (`browser_toolset_20260801`) in the Claude API defines three event types for the `state_changes` array of the `browser_state` block your application returns:

- `download_started` when the transfer begins
- `download_completed` when it finishes
- `download_failed` when it fails or is canceled

Each of the three includes `download_id` and `url`. You choose the `download_id` yourself, for instance `"dl-1"`, and repeat it on the later event, which is how a start on one result is matched to a completion or failure on another.